**Claude Cowork: where tasks run**

Claude Cowork, available on paid Claude plans, carries out multi-step tasks in the cloud. The work executes on Anthropic's servers inside an isolated environment, and both the sessions and their files are saved to the user's Claude account. Two things follow from that design: a task goes on running after the laptop is closed, and the same session can be opened from any surface, such as the web, the desktop app, or the mobile app.